**Design note: interpreting prompt-cache signals in a Claude API monitor**

A broken prompt cache raises no error on the Claude API, so our monitor has to separate real problems from harmless or inconclusive readings. It uses the response `usage` object and, where the platform offers it, cache diagnostics, the opt-in server-side comparison of consecutive requests.

**Writes are recorded by lifetime.** Besides the total `cache_creation_input_tokens`, the monitor stores the breakdown under `usage.cache_creation`: `ephemeral_5m_input_tokens` and `ephemeral_1h_input_tokens`. The split by TTL helps trace writes we did not anticipate.

**Server-tool writes do not alert.** In a request that already caches, web search and similar server tools insert their own 5-minute write following the tool results. We never marked that position, but the behavior is normal.

**Uncompared turns are labelled unknown.** The diagnostic results `unavailable` and `previous_message_not_found` both indicate that the server compared nothing. The latter usually points to a predecessor that lacked the `diagnostics` object, came from another workspace, or has aged out. A result of `{"cache_miss_reason": null}` means the comparison had not finished, so the monitor defers to the following turn.

**A null result is not counted as a hit.** When `diagnostics` itself is `null`, the requests matched up to the last cache breakpoint. Whether the cache was read is a separate question, answered by `cache_read_input_tokens`.

**Write size is judged against the tier.** The cache has tools, system and messages tiers, in that order, and a change removes only its own tier and those beneath it. A message edit should leave cached tools and system content readable, whereas a tool-definition change clears all three.